Last week Elena, deputy general counsel at a retailer, reviewed one law firm's spend with Claude. Next week she has three more firms, and she dreads re-attaching the billing rules and re-explaining how her team likes things done each time.

The fix in Claude Cowork is to save the working folder as a project. The working folder is the one on her machine that holds the outside counsel billing guidelines and the matter budget tracker, added through Add folder in the Claude desktop app. Once it is saved as a project, her guidelines, instructions and memory stay attached for the next firm review. Claude still reads from the folder and writes each variance table and set of talking points back to it.